Safety Cases set the timing for changing or removing a workspace's customer-owned Amazon S3 bucket in Enterprise Frontier Safeguards (EFS, beta). Two things have to happen first: you respond to the workspace's open Safety Cases, and you wait until they close. Responding alone doesn't complete the prerequisite. If you change or remove the bucket ahead of that, Anthropic might not read your response file.